Anthropic's alternative system prompt for Haiku executors such as Claude Haiku 4.5 is a single block for the beta advisor tool, which lets the executor consult a stronger model. It repeats the standard guidance on when to call the advisor and how to weigh the advice. It then adds two things: a paragraph directing consults on design, architecture and risk questions, and a "Hard rule" checkpoint before the first state-changing action.